For `thinking_dropped`, the billing rule is the same across all reasons: the block costs nothing. This entry type appears in `input_transformations`, the Claude Messages API's beta report on replayed thinking blocks (header `thinking-binding-controls-2026-08-01`), and it means that the API removed the block from the request. The `reason` may be `prefix_binding_mismatch` (the history changed), `model_binding_mismatch` (the current model cannot read the block) or `organization_binding_mismatch` (another account sent it). None of the three leads to a charge for the removed block.